**Q: My Claude Desktop Setup export suddenly says `allowedEgressHosts` where I've always had `coworkEgressAllowedHosts`. Do I need to rename everything right now?**

No. Both old and new names work from 19.28495.0 on. Claude Desktop v19.56994.1 (2026-12-22) began showing newer names for four managed settings in the settings reference, the policy templates, and the Setup window's macOS and Windows exports:

| New name | Old name |
| - | - |
| `allowedEgressHosts` | `coworkEgressAllowedHosts` |
| `taskSessionRetentionDays` | `coworkSessionRetentionDays` |
| `workspaceVmDiskSizeGB` | `coworkVmDiskSizeGB` |
| `workspaceVmIpv6Enabled` | `coworkVmIpv6Enabled` |

Check your older installs before switching. Versions before 19.28495.0 read only the old names, and on Linux they can refuse a whole settings file that holds a new one.